**I turned thinking on in the Claude API, and my parser crashed because the reply to a tool result had no thinking block. Bug on Anthropic's side?**

That is expected behavior, so the parser needs to change. In a tool loop, Claude determines afresh for each request whether thinking is needed. The `thinking` block, which holds Claude's reasoning, can therefore be absent before a tool call or after a tool result.

Take a weather lookup that spans two requests. The first normally looks like `[thinking] [tool_use: get_weather]` and the second like `[thinking] [text]`, but either `thinking` block may be missing. Write your code to check each block's `type` instead of assuming that the first block is always `thinking`.